Session transcripts remain until a developer deletes them in Claude Managed Agents, a beta feature whose sessions are stateful resources. Across `/v1/agents`, `/v1/sessions` and `/v1/environments`, the data handling status for zero data retention, abbreviated ZDR, is "not eligible". The only case outside that rule is self-hosted Managed Agents under Legacy ZDR.